**Q: I'm new to the Claude Agent SDK in TypeScript. I've written a JSON Schema called `todoSchema`. Where do I hand it over, and how do I tell which streamed message has my data?**

Put the schema in `options.outputFormat` when you call `query`, then watch for the result message:

```typescript
import { query } from "@anthropic-ai/claude-agent-sdk";

try {
  for await (const message of query({
    prompt: "Find all TODO comments in this codebase and identify who added them",
    options: { outputFormat: { type: "json_schema", schema: todoSchema } }
  })) {
    if (message.type === "result" && message.subtype === "success" && !message.is_error && message.structured_output) {
      console.log(message.structured_output);
    }
  }
} catch (error) {
  console.error(`Session ended with an error: ${error}`);
}
```

All four conditions must hold before you use the data: the message is a result, its subtype is `success`, `is_error` is false, and `structured_output` is present. A `success` subtype alone doesn't prove the run produced an answer. The agent can use tools along the way. The `try`/`catch` is there because a single-shot `query()` throws after yielding an error result.